**Measured effect of clear and direct prompting**

The "being clear and direct" technique produced a measurable gain in the meal-plan example of the Claude Academy course "Claude with Amazon Bedrock". Only the opening line of the prompt to Claude was restructured, from "What should this person eat?" to "Generate a one-day meal plan for an athlete that meets their dietary restrictions." The evaluation score for that example rose from 2.32 to 3.92.